`/sign` is the slash command in the PDF Viewer plugin for Claude that places a signature or initials image on a PDF. What it puts on the document is an image, showing either a signature or a set of initials. It is one of four commands in the plugin, the others being `/annotate`, `/fill-form` and `/open`.